Sonnet and Haiku support for structured outputs, the Claude API's way of holding responses and tool inputs to a JSON schema, covers six models. Four are Sonnet models: Claude Sonnet 5.6, Claude Sonnet 5.5, Claude Sonnet 5 and the earlier Claude Sonnet 4.6. Two are Haiku models: Claude Haiku 5.5 and Claude Haiku 4.5. Each supports JSON outputs (`output_config.format`) and strict tool use (`strict: true`).